Candidates for a community orchestra audition over Zoom, and some wait outside the main meeting until called. Tomasz is building the Windows app that runs the day, and he wants to tell only those waiting that the schedule has slipped.

The audience category of a message in the Zoom Meeting SDK is the enum `SDKChatMessageType`, passed to `SetMessageType` on the message builder `IChatMsgInfoBuilder`. The Windows chat example in the partner-built Zoom plugin, in Anthropic's knowledge-work-plugins repository, lists five values:

```cpp
enum SDKChatMessageType {
    SDKChatMessageType_To_None,              // Invalid
    SDKChatMessageType_To_All,               // To everyone
    SDKChatMessageType_To_Individual,        // Private message
    SDKChatMessageType_To_Individual_Panelist,  // Webinar panelist
    SDKChatMessageType_To_WaitingRoomUsers   // To waiting room
};
```

Tomasz's case matches `SDKChatMessageType_To_WaitingRoomUsers`. A message to everyone uses `SDKChatMessageType_To_All`, a private one uses `SDKChatMessageType_To_Individual`, and a webinar panelist has `SDKChatMessageType_To_Individual_Panelist`. He avoids `SDKChatMessageType_To_None`, which is marked invalid.